**Pulling conversations and activity out for review**

Kwame, a security analyst at a software vendor, has been asking colleagues to copy and paste their Claude chats into a shared folder whenever he wants to look at how the tool is used. The folder is patchy, and it tells him little about activity.

On Claude Enterprise, the Compliance API replaces this workaround. Conversations are retained according to the organization's own policy, and they can be exported through the Compliance API. The same API supplies activity logging for security monitoring, alongside Audit Logs.

For an organization that hasn't launched yet, two items on the Claude Enterprise pre-launch checklist cover this ground: documenting data retention policies, and configuring access to the Compliance API and Audit Logs. Since retention follows the company's policy, Kwame should know what that policy says.